# Questions and Answers: "Archived" Events in the Compliance API Activity Feed

Several objects on the Claude API platform can be archived, and the Compliance API activity feed (`GET /v1/compliance/activities`) gives each its own `activity_types[]` value.

**How does an archived agent appear, compared with a deleted one?**
Archival is `platform_agent_archived` and deletion is `platform_agent_deleted`. The remaining agent types are `platform_agent_created` and `platform_agent_updated`.

**What does `platform_memory_store_archived` say about the store?**
The agent memory store no longer accepts new memory writes and cannot be attached to new sessions. Archiving does not block privacy scrubbing, because deletion and redaction remain permitted.

**What is a federation issuer, and which type marks its archival?**
An OIDC federation issuer is the registration of an external identity provider that federation rules can trust for workload authentication. It enters the feed as `platform_federation_issuer_created`, changes as `platform_federation_issuer_updated` and is archived as `platform_federation_issuer_archived`.

**Is disabling a federation rule for a workspace logged as archival?**
No, these are separate types. `platform_federation_rule_archived` records that the OIDC federation rule was archived. `platform_federation_rule_workspace_removed` records that a rule was disabled for a workspace, and `platform_federation_rule_workspace_added` records that it was enabled for one. An edit to the rule is `platform_federation_rule_updated`.

**Can one request cover all four kinds of archival?**
Yes, since `activity_types[]` is an array:

```http
GET /v1/compliance/activities?activity_types[]=platform_agent_archived&activity_types[]=platform_memory_store_archived&activity_types[]=platform_federation_issuer_archived&activity_types[]=platform_federation_rule_archived
```